A developer writing a help assistant for appliance repair technicians uses Claude through Microsoft Foundry (hosted on Anthropic). Every chat includes the same service manuals, and he is tired of shipping them with each call. His design sketch also has an agent opening the manuals inside its own sandbox.

The first half of the plan matches the Files API, which keeps an uploaded file and returns a `file_id` for later requests. On Microsoft Foundry (hosted on Anthropic), it is available with the Messages API on all models. He uploads each manual once and refers to its `file_id` in a `document` block.

The sandbox idea needs another look. Managed Agents is not listed as a supported API for the Files API on Microsoft Foundry (hosted on Anthropic). That pairing is available on the Claude API, Claude Platform on AWS and Claude Models on Google Cloud (Anthropic managed).